**We let admins update the bot's system prompt live, even for chats already in progress. Any risk with Claude's thinking on?**

Yes. On the Claude Messages API, a changed system prompt can invalidate the thinking blocks that come after it in the conversation. Thinking blocks are the parts of a response that hold Claude's reasoning, including a signature (an encrypted copy of the full thinking) that Claude can pick up in a later turn.

The system prompt is one of three things that carry this risk. Altering the tools, or editing earlier messages, can have the same effect on later thinking blocks. Some edits are safe, and the rules for preserved thinking spell out which ones, so check a live-update feature against those rules before shipping it.